Must every agent in a Claude Managed Agents (beta) multiagent session use the coordinator's model? No. Planning and code changes can go to an engineering lead on `claude-opus-5-6`, while concurrency review and test writing go to specialists on `claude-sonnet-5-6`. High-volume extraction from documents can go to a fast extractor on Claude Haiku 5.5. The mix comes from the `model` value given to each agent when it is created, which the Python SDK takes per call:

```python
# in the lead's client.beta.agents.create(...) call
model="claude-opus-5-6"
# in the reviewer's and the test writer's calls
model="claude-sonnet-5-6"
```